Folder access in Claude Duet for Mac, which lets Claude search and read files in folders added in Settings > This Mac, has limits on what can be added. The home folder is allowed, except for its Library and hidden files. System folders and source code folders can't be added. On Team and Enterprise plans, the organization's computer use setting covers folders too.